**Q: My Agent Battle run is going and I'd love to see what the bot is doing down there. Can I watch it somehow?**

Yes, in a browser on your own machine. During a run of Agent Battle, Anthropic's Minecraft workshop on Claude Managed Agents, open this address:

```
http://localhost:8088/view
```

The page shows your bot's first-person camera, along with a live diamond counter and the bot's inventory. That lets you follow the diamond count through the 5-minute run while the cloud agent drives the bot. The workshop's README also lists a fallback address for the viewer, `localhost:3007`.